Deploying the Claude Office add-in can require a tenant to approve two things once: Entra SSO (single sign-on) and the Microsoft Graph access that Outlook uses. Both approvals are granted through Azure admin consent URLs. An administrator gets those URLs from the `/claude-for-msft-365-install:consent` command, which belongs to the claude-for-msft-365-install plugin in the anthropics/financial-services repository on GitHub. That plugin is admin tooling for pointing the add-in at an organization's own cloud instead of Anthropic's API.